Before shipping a library catalog research bot, its maintainer wants to know what makes the chain of searches stop. The bot uses the beta SDK tool runner, a helper that runs the tools Claude asks for and loops through the conversation, and he has been planning a counter variable as a safeguard.

The runner gives him three exits. By default it keeps looping until Claude returns a message without a tool use. It also stops on reaching `max_iterations`, an optional limit that applies only if he sets it, which makes the home-made counter unnecessary. That setting is spelled `maxIterations` in C# and PHP, `.maxIterations()` in Java, and `MaxIterations` in Go.

The third exit is in his own loop body. Since the runner is an iterable that yields Claude's messages, a `break` statement ends the loop at any iteration, for example once a message shows the book was found.